Which Go call sends a local document to the Claude Files API? Guessing `New` or `Create` gives the wrong name. With Claude API Go SDK 1.65.0 or later, where the Files API is out of beta and takes no beta header, the developer fills in an `anthropic.FileUploadParams` struct and passes it, after the context, to `client.Files.Upload`.

```go
report, err := os.Open("report.pdf")
if err != nil {
    log.Fatal(err)
}
defer report.Close()

meta, err := client.Files.Upload(ctx, anthropic.FileUploadParams{
    File: anthropic.File(report, "report.pdf", "application/pdf"),
})
```